`error.details.error_code` is a field on some Claude API error responses that names one specific cause. It is useful because a single error `type` can cover several causes. The API reference lists all codes under `ErrorDetails`, and that set can grow. When an error has no code, or has one your handler doesn't recognize, handle it by its `type` or its HTTP status.